A single `already_registered` object in `failed_checks` has two possible meanings for Amazon S3 External Storage (customer-owned storage activated through the Admin API, Enterprise Frontier Safeguards beta). Another Anthropic organization may have used part of the setup, and External Storage belonging to a deleted organization can still count. Alternatively, the bucket name is in use in a different AWS account. Where another organization has used your AWS account, you can keep that account: check that you deployed Anthropic's setup file for this bucket, then call activate again.